Priya maintains an internal Model Context Protocol (MCP) server for a logistics firm. She has bookmarked a design document about tool schemas and wants to know whether she can treat it as the rulebook for her next release.

The document is SEP-2106, titled "Tools `inputSchema` & `outputSchema` Conform to JSON Schema 2020-12". It is a Standards Track MCP proposal, created on 2026-01-06, that has reached Final status. A Final proposal like this one is preserved as a historical record of the design as it was accepted, so protocol changes made after finalization do not appear in it.

Priya can read SEP-2106 to understand why MCP loosened the schemas that describe a tool's arguments and results. For the requirements her release must meet, she should check the current MCP specification and its changelog, which are authoritative.